Which API paths carry the "Not eligible" marks for HIPAA and for zero data retention (ZDR) in Claude Managed Agents? Three of them do, and the same status covers each one. On the ZDR side, self-hosted Managed Agents under Legacy ZDR is the single case that is excepted. Managed Agents is in beta, and the endpoints to which this data handling status applies are `/v1/agents`, `/v1/sessions` and `/v1/environments`.